A script that prints the length in tokens of each reply it streams from the Claude API gets that number from the complete message. In the Anthropic PHP SDK, pass every stream event to a `MessageAccumulator`, confirm with `isComplete()` that the stream finished, and call `message()`. The returned message has a `usage` object, and the count of generated tokens is its camelCase property `outputTokens`.

```php
$message = $accumulator->message();
echo $message->usage->outputTokens, "\n";
```